**Q: Claude Integrations: what do they actually connect to, and who builds the other end?**

They connect Claude to remote MCP servers, and they work across Claude's web and desktop apps. MCP stands for Model Context Protocol, an open standard from Anthropic that connects AI apps to tools and data. As Anthropic described it in the May 1, 2025 announcement of Integrations, there are two roles. Developers can build and host servers that enhance Claude's capabilities. Users can discover those servers and connect any number of them to Claude.